**What a person with push access can do to a Claude Security CI scan**

Someone who can push to a repository is able to change the scanning workflow, make use of its model credential and get the check to pass. A pull request is a risk in itself too, since its text can steer a scan and its code can be run by that scan. For these reasons, the CI documentation of the Claude Security plugin for Claude Code limits use of its GitHub Action to places where every person with push rights is trusted.